A chess-coaching service logs the `id` of every Messages API response next to the student's account. When Anthropic asks it to investigate some messages, a developer wants to match them to students and reaches first for a user field.

In a Safety Case file from Enterprise Frontier Safeguards (beta) on Claude Platform, `transcripts[].item_id` is the better match. It holds the `id` of the Messages API response, such as `msg_01XFDUDYJgAACzvnptvVoYEL`, which the service already logs. `transcripts[].user_profile_id` names the user profile that sent the message, but Anthropic can leave that key out even if you sent a profile. In Python, with `case` as the parsed file:

```python
for t in case["transcripts"]:
    print(t["item_id"], t.get("user_profile_id"))
```

Check `derived_data_object_keys` too. It lists the object keys of any extra files that Anthropic adds about the case and is `[]` when there are none.